A version bump in Claude Managed Agents (beta) happens when an update changes an agent, the persisted config that sessions reference. Its effect depends on when a session starts. Sessions already running keep the version they are pinned to. Sessions created afterwards receive the latest version, unless the `agent` field pins one explicitly:

```
{type: "agent", id, version}
```